A separate database role for migrations is a customization of self-hosted Claude Managed Agents that adds a step to every upgrade. The servers need privileges on new tables in order to start, so the new release's configuration must name the role that the servers use. On Kubernetes, set `migrate.grantTo` in the server values file. On Docker Compose, set `store.migrate_grant_to` in `compose.config.yaml`. In both places the value is the servers' role, not the migration role.